**Requiring confirmation for specific tools in Claude Code**

A user who wants a confirmation prompt every time Claude Code is about to use a particular tool can configure that behavior with the `/permissions` command. The option applies to specific tools that the user chooses. It shipped in Claude Code 1.0.72, where the changelog lists it under the name "Ask permissions".